Hana, a freelance translator on Claude's Max plan, reported a problem to Anthropic last week with screenshots and the exact error text. The thread has been quiet since. She wants to nudge it, but she worries that she will have to explain everything from scratch.

A reply in her existing support conversation solves both concerns. When a user answers in a conversation that is already open with Anthropic support, it goes back into the queue and keeps its full history, so her earlier messages stay with it.

She has two ways to do this. She can write in the support messenger, opened in Claude by clicking her initials or name in the lower left corner and choosing "Help" and then "Get help." Or she can reply to a support email sent to her Claude account's address, since chat and email form one conversation.